**`created_at` and `updated_at` filters on List projects**

The `created_at` and `updated_at` query objects of the Compliance API's List projects endpoint (`GET /v1/compliance/apps/projects`) filter projects by time. Both are optional. Each object takes four optional keys: `gt` for after a time, `gte` for at or after it, `lt` for before it and `lte` for at or before it. Every value is a date-time string in RFC 3339 format, such as `2025-06-01T10:00:00Z`.